**Worked example: looking up a fund with Franklin Templeton Funds and Insights**

Suppose that a user has added Franklin Templeton Funds and Insights, a plugin from the Claude marketplace for exploring public Franklin Templeton fund information, fund document links and published investment insights. The steps below follow the behavior described in the plugin's listing.

**Step 1: Ask about a fund.** The user types part of a fund's name and asks for information about it. Questions about a fund or product are one of the three uses that the listing names.

**Step 2: Resolve the name.** The partial name turns out to be ambiguous. In that case, the listing says, the connector returns candidates. The user selects the intended fund and share class from those candidates before continuing.

**Step 3: Find documents.** With the fund and share class settled, the user asks which documents are available. Finding available documents is the second named use.

**Step 4: Search the research.** The user then asks what Franklin Templeton has published lately on a related topic, which is the third use: searching recent investment research. The listing says that insights coverage is currently focused on the last three months, so a question about recent commentary fits that window better than a question about an older piece.

**Step 5: Check the references.** According to the listing, responses provide available source links, dates and disclosures. The user reads the date to see when an item was published, follows a link where one is given, and reads the disclosures that accompany the answer.